**What should I grep for in Claude Opus 4.8 requests?**

*Auditing a large codebase before moving it to Claude Fable 5.2. Which request settings work today and break later?*

Start with three that Claude Opus 4.8 accepts, just as Claude Opus 5 does:

- **`thinking: {type: "disabled"}`:** Claude Fable 5.2 always has adaptive thinking on and answers this with a 400 error. Delete it.
- **Forced tool choice:** a `tool_choice` of `any` or `tool` is rejected with a 400 error. Use `auto` with an explicit instruction and `strict: true` tools, or JSON outputs. Organizations with customer-managed encryption keys get neither structured option on Claude Fable 5.2 and validate tool input in code.
- **`computer_20251124`:** this computer use tool gets a 400 error on every platform except Amazon Bedrock. Declare `computer_toolset_20260801` instead.